The effort parameter steers adaptive thinking, the mode where a Claude model decides how much to think, and its Claude API default varies by model. Claude Fable 5.2 defaults to `high`; Claude Opus 5.6, Claude Sonnet 5.6, and Claude Haiku 5.5 default to `medium`. Thinking is adaptive and always on for Claude Fable 5.2, Claude Opus 5.6, and Claude Sonnet 5.6. Claude Haiku 5.5 has adaptive thinking without the "always on" label.